**Questions and Answers: Missing or Failing Sources in the Enterprise Search Digest**

*What does the digest depend on?*
The digest skill belongs to the Enterprise Search plugin, published in Anthropic's `anthropics/knowledge-work-plugins` repository on GitHub. Its job is to scan recent activity in all connected sources, such as chat, email and cloud storage, and turn it into a structured daily or weekly digest of what matters. It therefore needs at least one tool connected through the user's MCP settings.

*What happens when nothing is connected?*
Claude is instructed to guide the user with this message, in which the `~~` names are placeholders for kinds of tools:

```
To generate a digest, you'll need at least one source connected.
Check your MCP settings to add ~~chat, ~~email, ~~cloud storage, or other tools.
```

*What if a connected source fails or cannot be reached?*
The digest still goes ahead. The skill states: "Do not let one failed source prevent the digest from being generated." Claude is to produce the best digest possible from what remains and to add a note:

```
Note: Could not reach [source name] for this digest.
The following sources were included: [list of successful sources].
```

*How can a reader tell where the content came from?*
The output template carries that information throughout. Directly below the "[Daily/Weekly] Digest" title and its date or date range comes a "Sources scanned" line. Action Items follow as checkboxes that name the person, source and date. After them come Decisions Made, the topic or project groups with source attribution, Mentions, and Documents Updated.